The Zoom plugin's AI Integration guide, in Anthropic's knowledge-work-plugins repository, gives two options for a real-time transcription pipeline. Option 1 uses Zoom's built-in transcript, delivered through RTMS, the route to real-time meeting media. Option 2 takes the audio arriving over RTMS and sends it to an external speech-to-text (STT) service; the guide names Whisper and Deepgram as examples. Both options depend on RTMS, one for finished text and the other for audio.